How many price fields does a usage ledger need? A developer adding cost tracking to a beekeeping advice app sketches six, with separate ones for "reading saved text" and "keeping saved text fresh."

Five are enough. Anthropic prices Claude models in USD per MTok, meaning per million tokens, in these categories: base input tokens, 5-minute cache writes, 1-hour cache writes, cache hits and refreshes, and output tokens. A cache write stores a prompt prefix in the 5-minute or the 1-hour prompt cache. Reading a prefix from the cache also refreshes it, so one rate covers both of the developer's separate fields.

The ledger's own Python table for Claude Haiku 4.5 can look like this:

```python
haiku_4_5_usd_per_mtok = {
    "base_input": 1.00,
    "cache_write_5m": 1.25,
    "cache_write_1h": 2.00,
    "cache_hit_or_refresh": 0.10,
    "output": 5.00,
}
```